A robotics manufacturer runs Claude's sessions on its own infrastructure. Its developer added block rules for several hosts, but requests from those sessions still reach them.

The rules are Claude Tag domain entries: allow and block rules stored in a Bundle and managed with the Claude Tag API, which is in beta and limited to Claude Enterprise organizations. An entry can act on a request only when that request travels through Agent Proxy. For a self-hosted environment this is a condition to meet: the entries take effect only if the environment's sessions send their requests through an Agent Proxy.

The developer should check how the sessions route outbound requests. If they bypass an Agent Proxy, the block entries don't apply, however they are written. The manufacturer can run a proxy itself, a setup called Self-hosted Agent Proxy, and send the sessions' requests through it.